**Q: I run Claude Code with my API key exported in my shell profile, and I assumed every command works that way. Can I use `/eval-builder` like this?**

Not with an API key. `/eval-builder`, the command that tests `/code-review` on your past pull requests, is in public beta and requires a Claude subscription. API keys aren't supported, so if the `ANTHROPIC_API_KEY` environment variable is set in your shell or in your settings, remove it before you start Claude Code.

Check your version as well, because the command needs Claude Code v2.1.346 or later. One exception applies even on a Claude subscription: `/eval-builder` isn't available to organizations that have HIPAA enabled.